# Questions and Answers: Giving a Managed Agent Your Own Tool

*How does a developer add a project linter to an agent in Claude Managed Agents (beta `managed-agents-2026-04-01`) using raw HTTP?*

Declare it in the `tools` array of `POST /v1/agents`. The entry has `"type": "custom"`, a `name`, a `description`, an `input_schema` written in JSON Schema, and a `permission_policy`.

*Does a custom tool replace the built-in toolset?*

No. One array holds both kinds:

```json
"tools": [
  {
    "type": "agent_toolset_20260401",
    "default_config": { "permission_policy": { "type": "auto" } },
    "configs": [
      { "name": "web_fetch", "enabled": false },
      { "name": "web_search", "enabled": false }
    ]
  },
  {
    "type": "custom",
    "name": "run_linter",
    "description": "Run the project linter on a file",
    "input_schema": {
      "type": "object",
      "properties": {
        "file_path": { "type": "string", "description": "Path to lint" }
      },
      "required": ["file_path"]
    },
    "permission_policy": { "type": "auto" }
  }
]
```

*Why does `permission_policy` appear at two depths?*

The `agent_toolset_20260401` entry groups several tools. Its policy lives inside `default_config`, and `configs` turns individual tools on or off. The `run_linter` entry describes one tool and carries its policy directly. Under `auto`, a call can pause for approval. When nobody is watching the run, answer `deny`, and never answer `allow` to every paused call.

*What comes after the agent exists?*

A code-review setup needs a second call. The first, `POST /v1/agents`, supplies the model (`claude-opus-5-6` here), the system prompt and the tools. The second, `POST /v1/sessions`, sends `"agent": {"type": "agent", "id": "agent_abc123", "version": 1}`, `"environment_id": "env_abc123"`, `"async_tools": {"type": "enabled"}`, a `title` such as "Code review session", and `resources` holding the repository.

*Who runs the linter?*

The developer's code does. When the agent calls the tool and the call is allowed, run it and send a `user.custom_tool_result` event to `POST /v1/sessions/$SESSION_ID/events`.